The tres-ledger-link skill, which builds filtered TRES Finance ledger URLs in the TRES Finance plugin for Claude Code, has a rule for unknown identifiers. If Claude does not know the exact ID for a multi-select filter value, it is to look the ID up first by querying the BFF through the MCP tool called `execute`. The instruction on the alternative is direct: "Do **not** guess."